The value in the `webhook-id` header also appears in the JSON body, so a log line built from headers can be matched to one built from the payload. In the body, this opaque per-frame correlation identifier is `request_id`. Knowing which organization a request belongs to takes a second opaque value, one that may be null, named `tenant_id`. Both fields belong to the frames that Inference hooks, a feature for Claude Enterprise organizations only, send to an AI security server for an allow or deny verdict.